**Listing allowed choices in `doc:` feels flimsy**

*Right now my T-shirt size field is a `String` with `doc: "small, medium or large"`. Does the Claude Ruby SDK have something stricter for structured outputs?*

It does. An enum, meaning a field constrained to a set of values, is typed as `Anthropic::EnumOf[:a, :b]`, and the permitted values go inside the brackets. Swap it in for `String`:

```ruby
class Order < Anthropic::BaseModel
  required :size, Anthropic::EnumOf[:small, :medium, :large]
end
```

The `doc:` keyword adds a description to a field, which makes the schema more informative. `EnumOf` puts the choices into the field's type. The declaration is otherwise ordinary: `required` or `optional`, the symbol name, and then the enum in the type position. Pass `Order` as `output_config: { format: Order }` in `client.messages.create` as usual.